**Spotting mod hooks that can refuse an action**

Some hooks in a Claude Code mod (v2.1.287 or later) are able to refuse an action, and you may want to know which ones they are and whether each has a `.catch` handler attached. Running `claude plugin validate` on the mod's directory reports both things without executing the mod. A result such as `gating hook without .catch: tool.call` identifies the `tool.call` hook as one that can refuse and says it lacks the handler. Lines of this kind begin with the words `gating hook`.